**Q: To create a Zoom Team Chat channel I just POST to `/chat/channels`, right?**

No. In the Zoom Team Chat API, a channel is created on a path that includes a user ID: `POST /chat/users/{userId}/channels`, operation `createChannel`. The Team Chat reference in the partner-built Zoom plugin for Claude (anthropics/knowledge-work-plugins) lists only GET for `/chat/channels`.

The `/chat/users/{userId}/channels` path takes three methods:

```
POST   /chat/users/{userId}/channels
GET    /chat/users/{userId}/channels
DELETE /chat/users/{userId}/channels
```

GET lists a user's channels (`getChannels`). DELETE batch deletes channels (`batchDeleteChannelsAccountLevel`). POST and GET are filed under the Chat Channels tag, whereas DELETE on this same path belongs to the Chat Channels (Account-level) tag.